Embedded videos in a project moved from standalone Claude Design to Claude play only in some cases. Those using the Google Drive, Vimeo or Loom player can play on the page for people signed in to Claude who can open the video. Other embeds, such as YouTube videos or Google Slides, don't; in most cases a link appears instead and opens a new tab. With the HIPAA-ready configuration, no videos from other websites play on the page. Pictures linked from other websites don't show, so add them to the project. Video files up to 32 MB move with the project.